Among its important notes, the returns-analysis skill in Anthropic's anthropics/financial-services repository says that tax considerations can materially affect after-tax returns in a private equity deal. It names two examples: whether the transaction is an asset deal or a stock deal, and a 338(h)(10) election. The repository's README states that nothing in it constitutes investment, legal, tax, or accounting advice.